Two imports get a Python program polling nonstop for self-hosted sessions in Claude Managed Agents, which is in beta. The async client comes from the top-level `anthropic` package, and the worker class comes from `anthropic.lib.environments`. Open the client with `async with`, hand it to the worker along with three keyword arguments, and call `run()`. That class is `EnvironmentWorker`. Create the `workdir` directory before the program starts.

```python
import asyncio
from anthropic import AsyncAnthropic
from anthropic.lib.environments import EnvironmentWorker


async def poll(environment_id: str, environment_key: str) -> None:
    async with AsyncAnthropic(auth_token=environment_key) as client:
        worker = EnvironmentWorker(
            client,
            environment_id=environment_id,
            environment_key=environment_key,
            workdir="/workspace",
        )
        task = asyncio.create_task(worker.run())
        await task
```